**Tenant administrator list in Claude for Government**

The tenant administrator list is a specific membership list in Claude for Government, and it determines who has tenant-level administrative access. It is kept separate from the roles people hold inside individual organizations. Adding a person to the list does not make them an owner of any organization. The reverse also holds: giving someone the organization owner role does not add them to the tenant administrator list.